Admin consent links are how a Microsoft Entra Global Administrator without a Claude account approves the Microsoft 365 connector's two apps after adding them. `YOUR_TENANT_ID` is replaced with the Directory (tenant) ID from **Entra admin center > Overview**. The link for M365 MCP Client for Claude is opened in a browser first:

```text
https://login.microsoftonline.com/YOUR_TENANT_ID/adminconsent?client_id=08ad6f98-a4f8-4635-bb8d-f1a3044760f0
```

The link for M365 MCP Server for Claude comes second:

```text
https://login.microsoftonline.com/YOUR_TENANT_ID/adminconsent?client_id=07c030f6-5743-41b7-ba00-0a6e85f37c17
```

Every permission the connector requests appears on the consent screen, including those that let Claude change content. The administrator selects **Accept** for each app.